One hundred thousand tokens is the point at which SDK-based compaction fires if a developer enables it and names no threshold. Once usage passes 100k, the agent's history is summarized and cleared. The November 24, 2025 Claude Cookbook describes this value as well balanced for general long-running tasks, so it works as a starting point before tuning. It is the default of `context_token_threshold`, set inside `compaction_control` for `tool_runner` in the Anthropic Python SDK, version 0.74.1 or newer. Writing it explicitly looks like this:

```python
compaction_control={"enabled": True, "context_token_threshold": 100000}
```

Opus 4.6 users are advised to use server-side compaction.